**Full value list for `organization_role`**

*I've seen `admin` and `user` so far and assumed that was everything. Adding a database constraint, so I want to be sure.*

There are nine values. In the Compliance API's List organization users response, `organization_role` is one of `admin`, `billing`, `claude_code_user`, `developer`, `managed`, `membership_admin`, `owner`, `primary_owner`, or `user`. The field carries the user's built-in membership level within the organization you listed.

Custom role-based access control (RBAC) assignments are a separate axis. They are returned by List roles and are independent of `organization_role`, so store them apart from this column instead of expecting custom role names to appear in it.